**Am I right that a 403 from an MCP server means my token was accepted but just isn't allowed to do the thing?**

Yes. In the plugin-dev toolkit's MCP authentication reference for Claude Code plugins, 403 Forbidden is explained as "Token valid but lacks permissions." The suggested response is to check the token's scope and permissions, and to verify the workspace or tenant ID, which a plugin may send in a header such as `X-Workspace-ID` or build into the URL as `${TENANT_ID}`. The reference adds that admin approval may be needed. An expired token or a badly formatted header is filed under a different error, 401 Unauthorized.